**Our pipeline runs `claude plugin validate` on a Claude Code plugin and prints "Validation passed with warnings". Is the plugin broken, and can we make CI reject this?**

It isn't broken. That result means the manifest (`plugin.json`) loads, but the validator found something worth fixing. Typical causes are an unknown top-level field that Claude Code strips, a `name` that isn't kebab-case (lowercase words joined by hyphens, like `deploy-tools`), or a missing `version`, `description` or `author`.

To have CI treat those as blocking, add `--strict`, which turns warnings into failures:

```bash
claude plugin validate ./my-plugin --strict
```